Lena is a computer science student making her first contribution to the Anthropic SDK for Python. Each test she writes begins with several lines that construct a fresh connection object, and she wonders whether the project already supplies one.

It does. The CLAUDE.md guide in `anthropics/anthropic-sdk-python` says tests use the shared `client` and `async_client` fixtures from `tests/conftest.py`. A fixture is a ready-made object that pytest hands to a test. These two already point at `TEST_API_BASE_URL` and accept a strict-validation parameter. Having both also suits the guide's rule that tests cover the sync and async clients alike.

The guide allows one exception: a test builds its own client only when it needs specific client arguments. None of Lena's tests do, so she deletes her setup lines and takes the fixtures instead.